Halfway through the quarter, a marketing director suspects that her team's card purchases have climbed. She wants to see the budgets and the purchases themselves before she meets with finance. Her company tracks both in BILL.

The BILL integration for Claude includes two spend tools, which are operations whose names start with `spend_`. One is `spend_list_budgets` and the other is `spend_list_transactions`. By their names, the first lists budgets and the second lists transactions. BILL's Claude marketplace listing says that Claude can search card transactions and summarize what is trending, so the director can connect BILL to Claude and ask for the budgets along with a summary of trends in card transactions. Because the integration runs as the signed-in user and is read-only, she sees what her BILL permissions allow, and no budget is changed.